**MCP connector submissions require a remote HTTPS server**

An MCP connector submission to Claude's Connectors Directory is for a remote server, meaning one that is hosted on the internet and reachable over HTTPS. The developer portal at claude.ai/directory/manage asks the author for an `https://` URL for the server. A local MCP server doesn't qualify as a submission on its own. An author with a local server includes it in a plugin instead.